A newsroom tool already has a fact-checking agent and a copy-editing agent, and the developer wants the lead agent to be able to use those two, plus itself. Claude Managed Agents (beta, header `managed-agents-2026-04-01`) handles this with `predefined_agents`, an optional list inside the agent's `multiagent` configuration. Enabled `subagents` and enabled `workflows` each take their own list of up to 20 entries.

```json
"multiagent": {
  "type": "multiagent_20261001",
  "subagents": {
    "type": "enabled",
    "predefined_agents": [
      "agent_abc123",
      { "type": "agent", "id": "agent_def456", "version": 4 },
      { "type": "self" }
    ]
  }
}
```

All three entry forms appear here. A plain string gives an agent ID. The object `{type: "agent", id, version?}` gives an ID with an optional version, which lets the developer name version 4 of the copy editor. The entry `{"type": "self"}` refers to the agent being configured.